**Q: I assumed the HIPAA version of Claude was just for hospitals. We aren't a provider; we handle PHI on behalf of a health plan. Is it meant for us?**

Yes, it reaches well beyond hospitals. The HIPAA-ready Claude Enterprise offering is designed for HIPAA-covered entities and also for their business associates. The intended audience includes healthcare providers such as hospitals, clinics, and physicians; health plans and insurers; healthcare data processors; business associates that handle protected health information (PHI) on behalf of covered entities; and other HIPAA-regulated entities. A company handling PHI for a health plan fits the business associate description. Your organization has to be on a Claude Enterprise plan, either self-serve or sales-assisted, to use the offering.